PriMus bills of quantities in XPWE format, the closing of a construction site, and the works schedule known in Italian as the cronoprogramma all appear on the task list of one Claude plugin. The same list includes the report on new prices (verbale dei nuovi prezzi), POS, SAL, the specifications (capitolato) and a computo metrico, or bill of quantities, built from a project's papers. That plugin is Plintify, and the list comes from its own entry in the Claude marketplace.